**MCP server arguments and `MCP_` variables sent to a remote machine**

A secret passed as an MCP server's argument, or set in one of its environment variables that start with `MCP_`, travels unchanged to the remote machine when Claude Desktop runs Claude Code there over SSH. Put secrets in those places only if the remote machine is one you trust with them. Desktop does this for each MCP server, and it reads the arguments and variables from `claude_desktop_config.json`.